# FAQ for New Contributors to the MCP Registry Working Group

**What is this group?**
It is the Working Group (WG) that builds and maintains the official MCP Registry, an open catalog and API for publicly available Model Context Protocol (MCP) servers.

**When was it chartered?**
The first version of its charter carried the date 2026-04-08.

**Who leads it?**
Radoslav Dimitrov (@rdimitrov) of Stacklok is the only Lead. He became sole Lead on 2026-07-30, the date on which Tadas Antanavicius (@tadasant) of PulseMCP stepped down from the Lead role.

**Did Tadas Antanavicius leave the group at that point?**
No. He gave up the Lead position and remained a WG Member.

**Is a client library for the registry API part of the group's plans?**
Yes. Client SDKs are libraries that make it easy for clients and sub-registries to integrate with the registry API, and they are in scope. One of the charter's success criteria is that registry consumers have at least one client SDK available.

**Does that SDK have to be written by hand?**
It does not. A generated SDK satisfies the criterion, and so does a maintained one. A single SDK is enough to meet the threshold.

**How far along is the SDK work?**
The work item "Client SDK generation / publication" is listed as Ideating, with a Q3 2026 target and no champion named yet (TBD).

**Where does the group talk?**
It holds a weekly 30-minute Working Session for technical discussion, triage and proposal review, and it uses the Discord channel `#registry-dev`. The registry service code lives in the `modelcontextprotocol/registry` repository on GitHub.